**Forum answer: "My Claude batch is finished, so why can't I loop over the results?"**

> I submit work to the Message Batches API with the TypeScript SDK. I wait until `request_counts.processing` looks small, then run `for (const r of client.messages.batches.results(id))`, and it doesn't work. I also assumed a finished batch meant everything succeeded.

Three separate things need changing here.

First, use the right completion signal. The Message Batches API processes requests asynchronously, and a batch counts as complete when `processing_status` equals `"ended"`. The `processing` count is handy for progress logs. Retrieve the batch, test the status, and pause between attempts:

```typescript
let batch;
while (true) {
  batch = await client.messages.batches.retrieve(messageBatch.id);
  if (batch.processing_status === "ended") break;
  console.log(`processing: ${batch.request_counts.processing}`);
  await new Promise((resolve) => setTimeout(resolve, 60_000));
}
```

Second, fix the iteration. You await the `results` call itself, and what you get back is an async iterable, which a plain `for...of` loop can't consume. It takes `for await`, and the results come through one by one:

```typescript
console.log(`Succeeded: ${batch.request_counts.succeeded}`);
console.log(`Errored: ${batch.request_counts.errored}`);

for await (const result of await client.messages.batches.results(
  messageBatch.id,
)) {
  console.log(result.custom_id, result.result.type);
}
```

Third, drop the assumption about success. A batch can reach `"ended"` while holding requests that failed. The two totals printed above, `succeeded` and `errored` under `request_counts`, give you the overall picture. For any individual request, `result.result.type` states the outcome, so check it before you try to read a reply.